`/rest/agile/1.0/` is the base path of Jira Cloud's Agile API, which covers boards, sprints and epics. Its lists paginate with `startAt` and `maxResults`, and results appear under `.values`, or under `.issues` for issue lists. The jira-api skill in Anthropic's claude-tag-plugins repository warns that the `GET` issue-list endpoints for boards, backlogs, sprints and epics are deprecated. Their token-paginated enhanced equivalents under `/rest/software/1.0/` should be used instead.

```
GET /rest/agile/1.0/board/{id}/issue        # deprecated
GET /rest/agile/1.0/board/{id}/backlog      # deprecated
GET /rest/agile/1.0/sprint/{id}/issue       # deprecated
GET /rest/agile/1.0/epic/{idOrKey}/issue    # deprecated
```